**Practice set: promptable or non-promptable?**

Each item below is an offering built on Claude and used by your own customers, called end customers. Test it with two questions. Can end customers tell Claude what to do in their own words? Can they get back whatever they ask for? Two "yes" answers mean promptable. A "no" to either question, or to both, means non-promptable, provided the product really enforces that "no."

**Items**

1. After a meeting, people receive a summary. Your team wrote the instructions that produce it.
2. Shoppers describe what they want in free text and see items from your catalog, nothing else.
3. Programmers ask for anything and receive the code that Claude writes.
4. A person makes a purchase and sees "approved" or "declined."

**Answers**

1. Non-promptable. The first answer is "no." Instructions are limited when people only click a button, pick an option, or supply content while you alone write the instructions.
2. Non-promptable. The first answer is "yes," since shoppers use their own words, but the second is "no." Output is limited when people get only what the product allows, such as catalog listings or answers about their own bookings.
3. Promptable. Requests are free-form, and so is the result. Output is open-ended when people can get Claude to produce almost anything, such as code, essays, or a video of any scene.
4. Non-promptable, with both instructions and output limited.

**Follow-up.** Compare items 3 and 4 under Enterprise Frontier Safeguards (EFS) on Claude Platform. Which one can serve end customers who aren't eligible for EFS? The fraud check in item 4 can. With EFS, the coding assistant in item 3 could serve eligible end customers only.